**`EnvironmentWorker` and `client.beta.environments.work.worker(...)`**

In the Anthropic Python SDK, `client.beta.environments.work.worker(...)` returns an `EnvironmentWorker`, the full worker for running a managed agent's tools against a self-hosted environment. It polls the environment for work. For each session it then sets up the workdir (the working directory for the tools) and the skills, runs your tools, and keeps the work item alive until the session is done. This beta API is async only, so it is used with `AsyncAnthropic`. Its `handle_item(...)` method does the same job for one item you have already claimed.